The "inspect all connections" choice for a TLS-intercepting forward proxy in front of a Claude Enterprise MCP tunnel stack gives the proxy considerable access. It can read both of the tunnel's tokens, the connect token and the setup token. It can also send requests of its own to your MCP servers. The other available choice is to exempt the tunnel client from interception.